An IT administrator, Olumide, gets a recurring help-desk ticket. Staff click an intranet button that opens Claude on a shared project directory, and each time they are asked whether to use that directory. "I approved this yesterday," one ticket says. Olumide suspects the approval isn't being saved.

Nothing is broken. The button uses a Claude Desktop deep link, a `claude://` URL such as `claude://code/new` for Claude Code or `claude://cowork/new` for Claude Cowork, with a `folder` parameter:

```
claude://cowork/new?folder=%2FUsers%2Fme%2Fdocs
```

Claude Desktop treats any folder supplied through such a link as untrusted. It always shows a confirmation dialog before adopting the folder as the working directory, and this applies even when the user has trusted that same folder before. Olumide closes the tickets as expected behavior and adds a sentence beside the button telling staff to check the path and confirm it on each click.